Escalation is the third and final decision step in a Model Context Protocol (MCP) working group, after lazy consensus and a formal vote. It applies when the vote fails to resolve the matter, which covers three cases: no quorum, no passage, or a contested result. The Lead, who provides the group's operational leadership, is the person who escalates, and the matter goes to the Core Maintainers.